The server certificate on a university library's tunnel, which lets Claude search a catalog MCP server, is nearing expiry. The administrator expects to regenerate everything and upload a new certificate authority to Anthropic.

A narrower command exists in MCP tunnels on Claude Platform (research preview). `setup renew-cert` issues a new server certificate signed by the stored CA, the certificate authority that `setup init` generated and registered earlier. It makes no API calls.

The command has three flags. `--output` names the destination as `dir:/path` or `k8s-secret:NAME` and is required outside a Kubernetes pod. `--cert-duration` sets the new certificate's validity, `2160h` (90 days) by default. `--renew-before` skips renewal while enough time remains, and its default of `0` always renews. With Docker Compose:

```bash
docker compose run --rm setup renew-cert --output dir:/path
```